A data engineer wants Claude Code to work through a long batch of ETL script refactors overnight, but every command stops to wait for her approval. Her project already runs in a dev container, an isolated Docker environment defined alongside the code.

Inside that container she can start Claude Code for unattended operation:

```bash
claude --dangerously-skip-permissions
```

This is workable because the container runs Claude Code as a non-root user and keeps command execution inside the container. The isolation has limits, though. Claude can still modify any file in the bind-mounted workspace, and those edits show up directly on her host machine. It can also reach anything the container's network policy allows. A malicious project could exfiltrate anything accessible in the container, including the Claude Code credentials in `~/.claude`, so she should use the flag only with repositories she trusts.